Before June 15, 2026, an email with details and claiming instructions was due to reach eligible members of Claude Team and Enterprise organizations. Their admins had no step to take at that time, since claiming was left to each individual user. The email concerned the Agent SDK monthly credit, the separate allowance on Claude plans that applies only to Claude Agent SDK usage.